**Q: My instinct says a newer Opus must cost more per task than the older one. True for chart questions?**

It went the other way in Anthropic's Chartography measurements (100 chart-reading questions, run on Claude Managed Agents). With effort set to `low` for every model, Claude Opus 5.5 scored 68.7 at about $0.03 USD a chart. The earlier Claude Opus 5 scored 49 and cost $0.16 USD a chart.

Claude Fable 5.1 at `low` landed at 62.5 for $0.15 USD, so it too scored lower and cost more than Opus 5.5. These prices assume routine use, where the agent's shared system prompt and tools are read from the cache, and they leave out sandbox time. Spreads between runs reached up to 10 points.